**Picking how much of the agent's commentary to receive**

An application built on Claude Fable 5.1 can receive three levels of detail from a tool-calling turn. It can get empty progress-update `thinking` blocks, which is what happens by default. It can get the model's short notes on findings and next steps, showing every non-empty block as a status line. Or it can get those notes together with summarized reasoning. The Claude API setting behind the choice is `thinking.display`, and the matching values are `"omitted"`, `"updates"`, and `"summarized"`. The middle one is in beta and needs the header `thinking-display-updates-2026-08-18`.